**Code review question: OAuth-style token placed in `x-api-key`**

*A colleague's pull request takes the token from his `ant` CLI login and sends it to the Claude API as `x-api-key: <token>`. He says a credential is a credential. Should I approve?*

Ask him to change it. The two kinds of credential travel in different headers. `x-api-key` is only for API keys. An access token that comes from `ant auth login` belongs in the `Authorization` header as a bearer token, which means the word `Bearer`, a space, and then the token. In a `curl` command, the corrected line looks like this:

```bash
-H "Authorization: Bearer $(ant auth print-credentials --access-token)"
```

The command inside `$(...)` prints the access token of the CLI's active profile.